# The AWS reference deployment for Claude apps gateway

Anthropic's anthropics/claude-code repository on GitHub includes a directory, `examples/gateway/aws`, that holds reference deployment artifacts for running Claude apps gateway on AWS. In this design the gateway's upstream is Amazon Bedrock. The files are offered as a working example rather than a supported production deployment, and anyone who uses them is told to adapt them to their own environment.

## Services in the architecture

The reference design is built from four AWS pieces. For compute, the gateway runs on either ECS (Elastic Container Service) on Fargate or EKS (Elastic Kubernetes Service). Amazon RDS for PostgreSQL is the database, and AWS Secrets Manager is also part of the deployment. Authentication to Bedrock uses an IAM (Identity and Access Management) role.

## The image and its configuration

Two files in the directory describe the gateway itself. The `Dockerfile` defines the runtime image for the `claude gateway` binary, and it bakes in `gateway.yaml`, so the gateway's configuration file becomes part of the image.

The second file, `gateway.yaml.example`, is a template for gateway configuration. It is AWS-shaped, with Bedrock as the upstream and Okta as the IdP, or identity provider. The template's Bedrock upstream matches the rest of the architecture, in which the gateway reaches Bedrock through IAM-role auth.